Before a payment link or reminder goes out, the user gets a clear preview and has to confirm it. That safeguard is what the claude.com listing says always applies in the Intuit QuickBooks Plugin, where a user working in Claude can first add customers and products and afterward generate and send those payment links and reminders.